**Mount the directory, not the single file**

Persisting secrets from the MCP Inspector container (`ghcr.io/modelcontextprotocol/inspector`) by mounting just one file from the host is the wrong approach. Such a mount does not count as durable storage, and atomic replacement of the file is impossible. The mount belongs on the directory `/home/node/.mcp-inspector`, where secrets are written unencrypted unless a key is given. The file that must not be bind-mounted by itself is the Inspector's secrets file, `secrets.json`.